An upgrade from Claude Opus 4.7 that needs only a new model ID and some prompt re-tuning leads to Claude Opus 4.8 (`claude-opus-4-8`), the strongest Opus 4 series model. No breaking changes are added, because the two share one Claude API surface in which `budget_tokens` and sampling parameters are gone and adaptive is the sole thinking mode. Context is 1M tokens on both. Long prompts to Claude Opus 4.8 pay standard rates, without a long-context premium.